**Q: I'm an Org Admin and I clicked "Support" in the Claude for Government admin portal, expecting a ticket form. All I got was a help article. Did I do something wrong, or is the link broken?**

Nothing is broken. A help center article is what the "Support" link in the Claude for Government admin portal is supposed to open. Look in the lower right corner of that article for a messenger icon, then click "Send us a message", which starts the support process with Anthropic. The path is open only to Claude for Government Desktop Org Admins and Tenant Admins. Keep sensitive information out of anything you share with Anthropic's AI support bot.